While a music-lesson scheduler was disconnecting a studio's billing, the call came back `503`. An hour later the studio changed its mind and approved the app again. The developer now has to finish the cleanup without cutting off the fresh link.

A `503` from the Claude API unlink endpoint, `POST /v1/user_profiles/{id}/unlink`, means that only some Linked billing connections might have ended. Two recoveries exist:

- **Revoke by ID:** send `auth.claude.com` a revocation request for each `connection_id` stored before the failed request. This works at any time and leaves newer connections untouched.
- **Repeat the unlink with backoff:** this works within a day of the first request, but it also ends connections that the customer made since.

The studio's case calls for revoking by ID. Both routes belong to Claude Platform OAuth, a Beta Service that can change and might not suit production.